**Last spring's benchmark no longer describes the subtitle tool**

Months ago, the builder of a film subtitle translator tested every effort level on Claude Sonnet 5 and recorded the winner. After the move to Claude Sonnet 5.5, timing and spending per scene stopped matching those notes, even though the chosen level was left alone.

The old result doesn't transfer. Effort levels on Claude Sonnet 5.5 are recalibrated, so a level with the same name produces a different amount of thinking than it did on Claude Sonnet 5, and turns can run longer or shorter. Effort is the main control for how much the model thinks, and quality, latency, and cost follow from it.

The builder should rerun the translator's own evals, meaning its test scenes and scoring, across the effort levels on Claude Sonnet 5.5 and pick a level from the fresh numbers.